In a Python notebook, an analyst at a sports league opens two files of her new Claude add-on and hands the open file objects straight to the upload call as `files=[manifest, skill_md]`. The folder structure gets lost on the way.

The Python SDK sends a bare file object under its base name only. The Plugins API for Claude Enterprise organizations then receives `plugin.json` without its folder and does not find the manifest. A `(filename, file)` tuple keeps each path within the plugin:

```python
client = anthropic.Anthropic()

with (
    open(".claude-plugin/plugin.json", "rb") as manifest,
    open("skills/account-research/SKILL.md", "rb") as skill_md,
):
    plugin = client.organization.plugins.create(
        files=[
            (".claude-plugin/plugin.json", manifest),
            ("skills/account-research/SKILL.md", skill_md),
        ],
    )
```

Alternatively, she can open a single `.zip` or `.plugin` archive in `"rb"` mode and pass `files=[archive]`. Either call needs an Enterprise Admin API key with `write:plugins`.